**Choosing `--drain-wait-sec`, then the stop timeout**

`--drain-wait-sec` comes first when sizing shutdown for a Claude Code self-hosted runner. Set it to about the length of the turns and background tasks you want to let finish; the wait ends early if they finish first. Then set the stop timeout, the supervisor's wait after `SIGTERM`, to at least that value plus 80 seconds at default settings. With `--drain-wait-sec 120`, the recipes' `90` becomes `200`. Self-hosted environments are a public beta on Team and Enterprise plans.

```yaml
# Kubernetes
terminationGracePeriodSeconds: 200
```

```yaml
# Docker Compose
stop_grace_period: 200s
```